Converting a plain Claude API call in Ruby into a streamed one keeps the `max_tokens`, `messages` and `model` arguments and changes the method name. Where the code said `anthropic.messages.create`, the Anthropic Ruby SDK's streaming counterpart is `anthropic.messages.stream`, which uses Server-Sent Events (SSE). The code that consumes the result becomes a loop over the stream:

```ruby
stream = Anthropic::Client.new.messages.stream(
  max_tokens: 1024,
  messages: [{role: "user", content: "Say hello there!"}],
  model: Anthropic::Model::CLAUDE_OPUS_5_6
)

stream.each do |message|
  puts(message.type)
end
```